A value that an SDK version doesn't yet know should not raise inside a user's program, yet maintainers still want a type error when a new variant goes unhandled. The CLAUDE.md guide for Anthropic's Python SDK (anthropics/anthropic-sdk-python) meets both aims in its rule on exhaustive dispatch. A check against several types passes a tuple to `isinstance`, and the chain ends with a call that has no runtime effect because it is never placed outside `TYPE_CHECKING`:

```python
if TYPE_CHECKING: assert_never(x)
```